**Scope and limits of the browser use classifiers**

The classifiers that accompany Claude's browser use tool (`browser_toolset_20260801`) automatically scan browser output, for example page text or screenshots, for potential prompt injections, which are planted instructions meant to manipulate the model. On flagging one, they steer the model in use, such as `claude-sonnet-5-6`, to check whether the instruction truly came from you before acting. They supplement Anthropic's training of the model to resist injections, and your own precautions remain important. For use cases they don't suit, such as those without a human in the loop, contact support at https://support.claude.com/en/ to opt out.